**Four habits to request on a hard research question**

Several rival explanations, developed while the data comes in, are the first thing to ask of Claude on a complicated investigation. Second, have it record confidence levels in its progress notes, which improves calibration. Third, have it critique its own approach and plan at regular intervals. Fourth, have it keep a hypothesis tree or research notes file current, so information persists and the work is transparent. Together these help Claude's latest models (Claude 4.6 and later among them) cover large corpora methodically, and they make up Anthropic's structured approach for complex research.